A business journalist writing about how crypto firms talk about AI needs an on-record statement of one company's ambitions. Varsha Mahadevan, Senior Engineering Manager at Coinbase, gave one in Anthropic's case study on the exchange's use of Claude. Mahadevan said, "AI frees up hours each week for employees across various roles," and summed up the goal: "Our vision is two-fold: AI support for every customer and employee." On Claude specifically, Mahadevan said: "We think Claude will help Coinbase build solutions for different customer segments and bring a billion customers to the crypto economy." The billion-customer figure is an expectation that Mahadevan voiced on Coinbase's behalf, and the journalist should report it that way.